**Giving every user MCP servers: replace or add?**

An administrator who wants all Claude Code users to have certain MCP servers must decide whether users' own servers stay. If they should stay, the administrator puts remote servers in the `managedMcpServers` managed setting, which is the "provided servers" pattern. If servers that users configure in Claude Code should stop loading, the wanted servers go into `managed-mcp.json` instead, and that arrangement is called "fixed deployment."